Agents at different trust levels can't share one set of servers, database, and sandboxes when you run the Claude Managed Agents service yourself, because each level needs its own deployment. You also take over spotting unusual usage, hosting memory stores, securing the server, and whatever else the security model for self-hosted sandboxes leaves to Anthropic. That model, which proposes only a workspace and environment per trust boundary, otherwise still holds. These two adjustments are what distinguish security in self-hosted Claude Managed Agents.